Claude Haiku 4.5, the previous-generation Haiku, is still served on the Claude API under the model ID `claude-haiku-4-5`. Claude Haiku 3.5 and Claude Haiku 3 are retired on the Claude API, Claude Platform on AWS, Claude Models on Google Cloud (Anthropic managed) and Microsoft Foundry, and `claude-haiku-5-5` is the suggested replacement for both. Amazon Bedrock and the Google-managed Google Cloud offering keep their own schedules.